**After I set `sparsePaths`, my Claude Code worktrees have no project rules. What happened?**

I listed only my package folder and figured the config would come along automatically.

It doesn't come along unless you list it. `worktree.sparsePaths` uses git sparse-checkout to write the directories you name plus root-level files, and `.claude` is a directory rather than a root-level file. Add `.claude` to the array so that every worktree also has the repository's `.claude/settings.json` and `.claude/rules/`:

```json
{
  "worktree": {
    "sparsePaths": [".claude", "packages/my-app", "shared/utils"]
  }
}
```

With this configuration, Claude Code checks out `.claude`, `packages/my-app`, `shared/utils`, and the root-level files. Paths are relative to the repository root.